**`GET <bootstrapUrl>`: the Claude Desktop launch request**

`GET <bootstrapUrl>` is the request Claude Desktop sends at launch, after authenticating, to an organization's self-hosted bootstrap server. It carries a bearer token or the request headers that the administrator configured.

```http
GET <bootstrapUrl>
Authorization: Bearer <token>
```

The server returns a JSON object whose keys are the same managed-configuration key names listed in the configuration reference. Claude Desktop validates each key against the response schema, drops anything it doesn't recognize, and applies the result as the effective configuration.